Nothing in an Argo CD sync, a Helm install, or a Docker pull checks Anthropic's signatures on the MCP tunnel chart and images for Claude Enterprise. The signed items are the Helm chart and the two published images, `tunnel-gateway` and `tunnel-client`. Images that you build carry no Anthropic signature, so they fall outside the check. Ahead of every install or upgrade, verify the three published artifacts with cosign, version 3 or later.